An airline's engineering team has two jobs on the same sprint board. One is to screen the reviews that passengers post about flights. The other is to stop people from tricking the airline's Claude-powered booking assistant into ignoring its instructions. The team lead filed both under "moderation" and assumed that one guide would cover them.

Anthropic treats them as separate topics. Its content moderation guide is about using Claude to moderate user-generated content within a digital application, which describes the passenger reviews: users write them, and Claude assesses them. Moderating users' interactions with Claude itself is covered by different guidance, titled "Mitigate jailbreaks and prompt injections." The team should follow the content moderation guide for the review feed and turn to the jailbreak and prompt injection guidance for the booking assistant.